**Q: I'm new to Anthropic's lesson-planning skill for teachers. What is this `lesson.json` file for?**

In the `k12-lesson-plan-creation` skill, part of the GitHub repository anthropics/k12-teacher-skills, `lesson.json` is the common baseline for a lesson. Claude writes it at Step 5a, on every output path, before any document exists. The file settles what the lesson package contains: which documents there are, every task, support, answer space, vocabulary item, look-for and teacher note, and the exact wording of anything that shows up in more than one document. Because all of that is decided in one place first, the lesson plan, the student materials and the observation template cannot disagree with one another, whichever way they end up being made.